A team about to open-source its own code needs three things checked: the direct and transitive code embedded in it, the compatibility of its chosen outbound license with every embedded license, and the correctness of its LICENSE / NOTICE files. Someone considering one new package needs that package classified, along with its transitive dependencies where they are available. A whole dependency list, whether `package.json`, `requirements.txt`, `go.mod`, `Gemfile`, `Cargo.toml`, `pom.xml`, an SPDX or CycloneDX SBOM or a lockfile, gets each entry classified and obligations rolled up. These are the three analysis paths of the `oss-review` skill in Anthropic's ip-legal plugin from the claude-for-legal repository.